**Can I check a file's size in Claude tokens without writing any SDK code? Just a command I can drop into a Makefile.**

The `ant` CLI has a subcommand for it, `ant messages count-tokens`. For a file called `CLAUDE.md` in the current directory, the full command is:

```sh
ant messages count-tokens --model claude-opus-5-6 \
  --message '{role: user, content: "@./CLAUDE.md"}' \
  --transform input_tokens -r
```

`--model` names the Claude model to count against. Token counts are model-specific, so set it to the ID you use for inference. `--message` supplies a `user` message whose content points at the file through `@` and the path. The last line, `--transform input_tokens -r`, picks out `input_tokens`, the field that holds the count.